**Where the pull request controls went**

Chloe maintains an open-source charting library and merges several pull requests a week from Code sessions in Claude Desktop. One morning the bar above the message box was gone, and she went back to the browser to merge.

The controls had moved. Claude Desktop v2.42304.0 (2026-10-15) put pull request controls in the Changes card on the session rail, the column of cards to the right of the conversation. This change was not yet in third-party deployments at that release.

Each open pull request has a menu in that card with Auto-fix, Merge when ready, and auto-archive options. If Chloe can't see the rail, the Show session rail button at top right brings it back.